**How do I see which memory stores exist when I'm using Claude through Amazon Bedrock?**

Send a `GET` request to `/anthropic/v1/memory_stores`. This is the List Memory Stores (Amazon Bedrock) endpoint, part of the beta Claude API. It returns one page of memory stores at a time in a `data` array, and the stores are ordered newest first, so the most recent ones appear at the top.

Every query parameter is optional. A bare request gives you up to 20 stores and skips archived ones. If more results exist, the response's `next_page` field holds a cursor for fetching the next page, and it is `null` once you have reached the end.